When an administrator needs to know which role a service account holds in one workspace, the answer is the `workspace_role` field of the account's membership record. The Claude API represents that record as a `ServiceAccountWorkspaceMember` object. It is returned by `GET /v1/organizations/workspaces/{workspace_id}/service_accounts/{service_account_id}`, the Get Service Account Workspace Member endpoint, which must be called with an `org:admin` OAuth access token because Admin API keys are refused.